Two kinds of switch came to Claude Code on December 6, 2025, in version 2.0.60. For turning MCP servers on or off quickly, users gained `/mcp enable [server-name]` and its counterpart `/mcp disable [server-name]`. For switching off every slash command at once, the release supplied a command-line flag named `--disable-slash-commands`.